Problem Statements and Use Cases is an in-scope activity of the MCP Enterprise Interest Group, the Model Context Protocol (MCP) community group for enterprise deployment requirements. The group documents enterprise pain points and production failure scenarios, with the failure scenarios anonymized. Its purpose in doing so is to build an evidence base for prioritizing specification work.